The report file in a measured latency search is started before any comparison runs. In this staged search, many latency changes to a Claude API workload are weighed against each other on an eval. The plan and the decision rules are written into the file first. After that, each stage's results are recorded before the next stage's results are read, so no rule gets chosen after its result is known. A rule can still be changed later, and the reason for the change is written beside it.